To confine a third-party local Model Context Protocol (MCP) server without changing how the client communicates with it, you need a wrapper that still exposes stdin and stdout, since those streams carry the stdio transport. You also want the server to see its working directory and nothing else of yours. A container meets both needs, because the MCP client treats its streams just like those of an unwrapped process. Running each server in a container with minimal mounts, using a tool such as Docker or Podman, is the baseline and the default to fall back on.